**As a developer, I figure most of us write code in Claude Code and keep Claude Cowork for other things. Does that match what Anthropic reports?**

That matches. In "How people are using Claude Cowork," Anthropic says software developers most often use Claude Code for the key parts of their role: building, debugging and shipping code. Developers are much more likely to write code with Claude Code than with Claude Cowork, according to Anthropic, and what they do in Cowork is the connective, communications-focused work that surrounds every role, software engineering included. Anthropic found it perhaps unsurprising, then, that software development was a small share of Cowork use, at 8.7% of sessions sampled in May 2026.